**A new header and a longer wait for Claude usage data**

Code accustomed to seeing usage about 30 minutes after the fact (and cost daily) from `/v1/organizations/usage_report/messages` and `/v1/organizations/cost_report` must allow for refreshes typically within 4 hours, up to 24, after migrating. It must also send a beta header the legacy API lacked: `anthropic-beta: analytics-usage-cost-2026-08-24`, on each call. Much else stays put: the credential, `anthropic-version`, the names `starting_at` and `ending_at`, `[]` on arrays, field names for pagination, tokens and cost, and usage buckets of `1m`, `1h`, or `1d`. The destination of this migration is the Usage and Cost Analytics API.